A lawyer running a one-person office advises local businesses on their supplier contracts. Questions like "who approves above your threshold" make no sense to him, because nobody sits above him.

Anthropic's Commercial Counsel plugin (`commercial-legal`, in anthropics/claude-for-legal) accounts for this. When the user chooses solo or small firm without a hierarchy, its cold-start-interview skill tells Claude to skip or reframe the internal escalation chain. The replacement question is "when do you call in outside counsel or a colleague for a second opinion."

For such a practice, escalation maps to "consult" and not to "route for approval." The `## Escalation` table in his practice profile, the configuration file the interview writes, therefore lists consult triggers, meaning the situations where he seeks another lawyer's view. It does not list internal approval levels.